Ahmed manages data vendor contracts at an asset manager. Before the research team adopts Claude for Financial Services, he wants to see which of the firm's providers Claude can connect to out of the box.

The README of Anthropic's anthropics/financial-services repository lists its connectors, which are MCP servers that wire Claude to terminals, research platforms and document stores. The listed providers are Daloopa, Morningstar, S&P Global, FactSet, Moody's, MT Newswires, Aiera, LSEG, PitchBook, Chronograph, Egnyte and Box.

Ahmed can compare that list against his contracts, because access may require a subscription or API key from the provider. All the connectors sit in the core financial-analysis plugin and are shared with the other plugins. If the firm relies on a provider that is not listed, the team can point `.mcp.json` at its own data providers and internal systems.